**Claude for marketing teams: the building blocks**

A product launch needs copy, graphics and a readout of the results, and Claude can contribute to all three. Once it has a company's brand guidelines and approved wording, it drafts copy and lays out designs in that brand. With the team's channel tools connected, it can also build the results readout. Typical outputs are launch graphics, campaign briefs and results decks.

Three features supply the context that this work depends on.

A *connector* gives Claude access to a tool the team already uses. With HubSpot connected, for example, Claude looks up channel numbers itself, and nobody has to export and upload them first. Claude works through the user's own account in each connected tool, so its access matches that person's access.

A *project* keeps reusable files and instructions in one place, and each chat started inside it uses them. A brand project puts the guidelines and approved lines into every such chat without pasting. A team can also make a project for a single launch or for a long-running campaign.

A *skill* is a repeatable set of steps written down for Claude. The Marketing plugin adds a set of marketing skills at once. After the plugin is added, typing / and a skill's name runs that skill in any chat, and the team can customize the plugin so its skills follow their own process.

Recurring reports build on these pieces. A weekly channel readout or a monthly campaign report can be saved as a skill or run on a schedule, so the report is ready on time.